`desktop_extension_allowlisted` and `desktop_extension_removed_from_allowlist` are Compliance API activity types that refer to an organization's own allowlist: the first means a desktop extension was added to it, and the second means one was removed. The types `desktop_extension_blocklisted` and `desktop_extension_unblocked` refer to the global blocklist instead, marking an extension's addition to it and removal from it. All four can be used in the `activity_types[]` filter of `GET /v1/compliance/activities`.